**Getting a plain string out of `response.content`**

*New to the Anthropic Python SDK. I expected Claude's reply to be a string, but `content` is a list. How do I get the words?*

A Claude Messages API response holds its content as blocks, each with a `type`. Select a block whose type is `"text"`:

```python
response = client.messages.create(
    model="claude-opus-5-6",
    max_tokens=1024,
    messages=[{"role": "user", "content": "Hello!"}],
)
text = next((block.text for block in response.content if block.type == "text"), "")
```

The generator skips non-text blocks, and `next` returns the first match. Its second argument, `""`, is the result when the response has no text block at all. Note that only the first text block is returned; later ones are ignored. Check `response.stop_reason` as well, since `max_tokens` means the text is truncated.